Roughly 46 hours and roughly 72 hours after a request are the two marks to watch when Anthropic can't write encrypted prompts, responses, and model reasoning to your bucket. Before the first, the bucket has to be working again with every workspace still using it, or the data can be lost. By the second, retries end and the data is deleted beyond anyone's recovery. These deadlines apply to Sealed Safety Data on Google Cloud Storage in the Enterprise Frontier Safeguards beta.